**Briefing: Claude and Slack at Salesforce**

*Context.* When Anthropic's case study "Re-engineering how a global enterprise builds itself" was originally published on Oct 26 2026, Salesforce had 83,000 employees, and more than 60% of them used Claude. The company was in the process of making Claude Code and Claude Enterprise available to every developer and knowledge worker as its preferred AI assistant and productivity tools. Beyond engineering, the study names three places where Claude and Slack meet.

*Slackbot.* This is the AI assistant built into Slack, and Claude powers it. The case study put its use at 99% of Salesforce employees. It credited Slackbot with an estimated 8.1 million hours of annualized productivity gains, a figure up more than 2x quarter over quarter.

*Claude Tag.* Teams use Claude Tag to hand work to @Claude in any channel. Slack was its launch partner.

*The Slack MCP.* Available in Claude Enterprise, the Slack MCP lets employees pull Slack context into Claude and act on it directly.

*Keeping the figures apart.* The two adoption numbers describe different things. The 99% figure counts Salesforce employees using Slackbot, while the figure of more than 60% counts Salesforce employees using Claude. The 8.1 million hours are attributed to Slackbot, and the number is an annualized estimate.